An operations manager disagrees with a finding during setup of Claude for Manufacturing: two of his systems show different times for the same work order completion. He expects a debate about who is right.

The plugin's `onboarding` skill tells Claude to state a disputed clock skew, meaning the measured gap between two systems' timestamps for one event, plainly and without argument. It gives this example wording:

> *"Your MES export reads one hour ahead of NetSuite on the same work order completion. I've recorded both declarations as you gave them and flagged the skew, so anything that correlates these two sources will say the alignment is unverified. Worth having IT check the MES server clock."*

After naming the gap, the statement keeps the timezone declarations as the user gave them, warns that correlations of the two sources will be marked unverified, and suggests that IT check the server clock.